**What does a 404 on a single local session mean?**

*Fetching one session by ID from the Compliance API gives 404. Can I tell whether it expired or never existed?*

The response doesn't say. For Claude Enterprise organizations, `GET /v1/compliance/apps/sessions/local/{session_id}` uses one 404 Not Found for four situations:

* The session belongs to an organization your key cannot read, including one under another parent organization.
* No such session exists.
* Zero data retention applies to the session.
* All of the session's calls have aged past retention.

A malformed ID is different and yields 400 Bad Request. A separate 404, with the message `Local sessions are not available.`, means local sessions are unavailable to your parent organization.

On success, you receive the same session object that the list endpoint returns. It has no surrounding envelope and holds metadata only, without transcript content.